**Claude Code and Claude Cowork Compared**

In an article dated April 29, 2026, Anthropic presents Claude Cowork as an extension of what Claude Code started. Both products give people an agent to which work can be delegated. They differ in setting and audience.

| | Claude Code | Claude Cowork |
|---|---|---|
| Setting | The command line, where it put an agent in 2025 | The desktop |
| Users | Developers | Everyone else at a company |
| What it reaches | Developers' most critical business systems | Local files and folders, connected apps like Slack and Google Drive, and the browser |

**The work on the developer side.** Anthropic reports that once Claude Code arrived, developers started delegating some of their most tedious and time-intensive workflows. Its examples are parsing through data, modernizing legacy systems and shipping features across multi-service codebases. This work took place while connected to critical business systems.

**The work on the desktop side.** Claude Cowork operates in the places where a company's work is already kept. A task may involve a file stored locally, a connected app such as Google Drive or Slack, or a page in the browser. Spreadsheets and presentations are covered through a pairing: used together with Claude for Excel and Claude for PowerPoint, Claude Cowork can carry context between spreadsheets and slide decks within one workflow.

**What they share.** Anthropic describes the underlying capability as the same in both. Claude Code gave it to developers in the command line, and Claude Cowork brings it to the desktop.